**Something from our MCP tunnel may have been exposed. How serious a response do we need?**

I'm writing the on-call notes for our Claude Enterprise tunnel and want a clear rule.

**Answer:** Pick between two procedures based on what could be exposed:

- **Leak response:** Use it when only one kind of token is at risk, either a connect token or a setup token.
- **Compromise response:** Use it when both kinds of token, a private key, or an Owner's account could be exposed.

The heavier cases involve credentials for impersonating your proxy. Both tokens together let an attacker add their own certificate authority (CA). A CA or server certificate private key is enough once paired with a connect token, and an Owner can create both tokens.